Patenting something whose infringement nobody can observe hands the idea to competitors and yields an unenforceable asset in return. Trade secret protection may therefore suit an invention that is practiced out of view better than a patent does. To surface this choice, a first-pass review asks whether a competitor's infringement would be noticeable. That review is the detectability screen, Screen 5 of `/ip-legal:invention-intake` in the ip-legal plugin of Anthropic's claude-for-legal repository.